The tab where a user creates a project decides how its use is billed. Starting from the Code tab means Claude Code billing, while starting from the Chat tab means Cowork billing. Neither Team nor Enterprise plans see a price change, and an organization's spend limits and admin model settings still apply. These usage rules cover the public beta of the new version of Claude projects.